Where an iOS or macOS app sends its Claude requests determines whether it can authenticate by proving its build is genuine. If the destination is the Claude API at `api.anthropic.com`, that option is open. For requests sent to any other host, it is unavailable. The option in question is App Attest authentication, offered through the Claude for Foundation Models Swift package (currently in beta).